The `statusLine` setting in Claude Code can display the model name and how much of the context window is in use. This configuration does so, and its `padding` of `2` adds two characters of horizontal spacing:

```json
{
  "statusLine": {
    "type": "command",
    "command": "jq -r '\"[\\(.model.display_name)] \\(.context_window.used_percentage // 0)% context\"'",
    "padding": 2
  }
}
```

The command reads `.model.display_name` for the name in square brackets and `.context_window.used_percentage` for the percentage. It runs in a shell and depends on `jq` being installed.